# Running a prompt on a timetable in Claude Desktop on 3P

Someone who wants Claude to handle the same prompt each weekday morning while they're away can save it with a schedule in Claude Desktop on third-party (3P). Every run happens in a fresh session. An 8:00 AM recurring run may begin as late as 8:10 AM, because recurring runs start within ten minutes after the set time. The feature is called a scheduled task and lives on the **Scheduled** page of the Claude tab or the Code tab. The per-task setting for punctual starts, found on the Claude tab's **Scheduled** page, is **Run at the exact time**.